Changing the numbers, data sets or material quantities for below-level science students is permitted on one condition: the structure of the investigation must remain fully intact. Otherwise, and by default, all three tiers work with identical values. Anthropic sets this default and its Below-only exception in rule R6, "Invisible modifications," of the science reference for the `k12-lesson-differentiation` skill.